The Contact Center Android 5-Minute Preflight Runbook, part of the Zoom plugin for Claude, has a fast decision tree with an entry for missing events. If events are missing in a Zoom Contact Center integration, the tree points to the listener: it was either registered too late or detached unexpectedly. The runbook's lifecycle order addresses the timing by saying to register listeners/delegates before taking actions.